The certificate authority (CA) in a typical Claude Enterprise MCP (Model Context Protocol) tunnel install is what lets Anthropic verify the proxy. The `setup` component creates it, along with the server certificate for `mcp-proxy` that the CA signs. Using a setup token, `setup` then adds the CA to the tunnel so that Anthropic can check the certificate against it. Renewal of the server certificate happens on scheduled runs of the same component.